A scheduling assistant for a community sports hall books courts using tools on the Claude API. Its test expects an availability lookup, then a member lookup, then the booking. In several runs the assistant looks up the member first, books the right court at the right time, and is marked as failing.

The fault lies in the eval's grader, the function that converts an output into a score. Whether it is an exact match, a unit test, an end-state check or an LLM judge, it should grade outcomes, not paths. Requiring an exact tool-call sequence, a particular phrasing or a specific intermediate step fails a model that solved the task in a different valid way.

The developer rewrites the check to confirm that the result is correct and appropriately grounded: the right booking exists and rests on real availability data. The order of calls is no longer dictated.